How a tool is identified when more than one Model Context Protocol (MCP) server is involved is a question that the MCP Security Interest Group still treats as open. No person is named as its champion on the group's discussion agenda, where it appears under the name "Tool identity across servers".